Detailed guidance on SQL best practices, rollback strategies and data integrity checks matters during a database migration, but it would clutter the instructions of the main agent in a Claude Agent SDK application. The place for it is the system prompt of a separate agent instance tailored to that job, with its own expertise and constraints. Such an instance is a subagent, here one named `database-migration`, and the benefit is specialized instructions and knowledge.